Schema complexity limits cap what a structured outputs request may contain, and exceeding any of them returns a 400 error. Claude Fable 5.2 sets these limits lower than Claude Opus 5.6 does. The count of strict tools is one example: 20 on Claude Fable 5.2, against 256 on Claude Opus 5.6. Compare existing requests with all of Claude Fable 5.2's limits before migrating, because the tool count is only one of them.